`--scope project` and `--scope user` change where Claude Code writes an MCP (Model Context Protocol) server that you add from setup instructions written for another client, such as Claude Desktop or Cursor. Without either option, the command writes to local scope. This holds whether you started from a URL, a launch command or an `mcpServers` JSON block. The command below has no scope option, so it writes to local scope:

```bash
claude mcp add --transport http example https://mcp.example.com/mcp
```